A team building an automated bug-fixer for open-source repositories limits how many tokens the model may write per turn, assuming that a truncated reply only costs one extra round trip. Their success rate drops, and they want to know what such a limit can do to a whole task.

That limit is the output cap, and Anthropic measured it on an internal benchmark of about 130 repository tasks, using a plain API agent loop with one attempt per task. Three caps were tested: 16,384, 64,000 and 128,000 tokens. In the Claude Opus 5.5 and Claude Fable 5.2 runs, a turn that hit the cap ended the entire attempt. If the bug-fixer's loop stops in the same way, one overlong turn can cost the whole task, so the team should compare caps by tasks solved.